Async tool loops built on the Claude Messages API have four responsibilities. The loop runs a slow tool in the background, answers the calls that Claude makes to the `wait` tool (wait calls), sends late results for work that finishes after the call was first answered, and ends every call that it stops. Anthropic's tutorial for such a loop uses a slow `run_tests` tool and a quick `list_packages` tool, and its program sends no progress updates. The loop needs a model that supports async tools.